# Troubleshooting: a Claude telemetry destination shows Disabled

**Symptom.** OpenTelemetry spans from the Claude API have stopped reaching your observability platform. On the OpenTelemetry settings page of the Claude Console, the destination (the registered OTLP endpoint that receives spans) shows **Disabled** in the **Delivery** column.

**Reading the column.** It has four states and can lag by up to a minute. **Healthy** means that the latest delivery succeeded, and **Failing** means that it failed. **No data** appears before the API has attempted any delivery. **Disabled** means that the destination gets no spans. Hover over **Disabled** for the reason, or over **Failing** for the error.

**Causes.** Apart from someone clicking **Disable**, the API itself disables a destination in two cases: the endpoint returned a `3xx` redirect, or all deliveries failed for 24 hours.

**Fix.**

1. Correct the underlying problem. For a redirect, use the URL that the endpoint redirects to.
2. Set the **Workspace** filter on the settings page to **All** and click the destination.
3. Click **Send test** to check the fix.
4. Click **Enable**.

**What to expect afterward.** Export resumes within about a minute. The column may show **Failing** with the previous error until the next delivery happens, so that state alone doesn't mean the fix went wrong. The gap in your traces stays, because the API dropped the spans while the destination was disabled and doesn't send them later.

**Earlier warning.** Organization admins can get an email when a destination's deliveries keep failing or when the API disables it. They can also get one when someone adds a destination or changes where or what it sends.